**I thought every MCP group had to spell out what it's allowed to decide. Does our Interest Group's charter need that?**

It doesn't. Under SEP-2149 (MCP Group Governance and Charter Template, created 2025-01-15, status Final), the "Authority & Decision Rights" section is marked WG only. Each Working Group (WG) must explicitly define its decision authority there, documenting which decisions it can make and at which authority level. Interest Groups do not make binding decisions, so they do not need the section.

A WG charter also doesn't have to restate how decisions are reached. The decision-making process and the escalation path are set in the SEP's governance rules, Sections 1.4 and 1.5.